`role_type` is the field in the Zoom Video SDK JWT that decides whether `ZoomVideoSDKBot` joins a session as host or as participant. In the Linux session-join example from the partner-built Zoom plugin in Anthropic's knowledge-work-plugins repository, `role_type=1` means host and `role_type=0` means participant. The example tests each role by giving the bot a token generated with the matching value.

```bash
# Test as host (role_type=1 in JWT)
./ZoomVideoSDKBot "host-session" "Host Bot" "$HOST_JWT_TOKEN"

# Test as participant (role_type=0 in JWT)
./ZoomVideoSDKBot "join-session" "Participant Bot" "$PARTICIPANT_JWT_TOKEN"
```